**Retrying a deny call, and denying after approval**

*"My job timed out while denying a spend limit increase request, so it may fire again. Will the repeat blow up? Also, I assumed I could use deny to undo an approval."*

Retrying is fine. The Deny Spend Limit Increase Request endpoint in the Claude API's beta organization API (POST `/v1/organizations/spend_limit_increase_requests/{spend_limit_increase_request_id}/deny`) is idempotent on a request whose status is already `denied`, so sending the denial a second time leaves it denied.

Your second assumption is wrong, though. If the request's status is already `approved`, trying to deny it returns HTTP 400. Deny does not reverse an approval, so have your job expect a 400 in that case and not keep retrying it.